Rafael schedules volunteers for a food bank and wants Claude to plan before it proposes a rota. He also wants to see that planning. He raised the effort level and wonders whether that was the right control or whether there is another one.

The feature he is after is thinking, which lets Claude spend more time breaking down problems, planning solutions and exploring different approaches before responding. In the Claude app, thinking and effort are separate settings, and they can be combined. The effort level controls how thorough Claude is with every response. The thinking toggle controls whether Claude works through its reasoning in an expandable section before responding. Rafael finds both by clicking the model name next to the send button. On models where thinking is always on, the toggle doesn't appear and only effort needs setting.